A platform engineer at a logistics company calls Claude through Amazon Bedrock from a Ruby worker. He has been handed a single key for Bedrock and wants to authenticate with it, but the copy of the Anthropic Ruby SDK in his lockfile is version 1.26.0.

He needs Bedrock API key authentication, which the Anthropic Ruby SDK (anthropic-sdk-ruby) added in version 1.27.0 on 2026-04-01. His 1.26.0 install, from 2026-03-31, is one release short.

A second Bedrock milestone followed within the week: version 1.30.0 (2026-04-07) created the Bedrock Mantle client. The two have different minimums. API key authentication calls for 1.27.0, while the Mantle client calls for 1.30.0. Version 1.34.0 (2026-04-14) later changed the Mantle client to use the auth header.